Publishing a live dashboard in the Claude for Manufacturing plugin is not a write to M365 or to any system of record. The page goes to the Claude artifact store, which belongs to the user's Claude account. The plugin's M365 read-only rule, stated in `artifact-style.md`, stands unchanged, and the dashboards give no skill a write path into SharePoint, Teams, the ERP, the CMMS or the quality system.